**`autoMode`: shape, scope and merging**

`autoMode` is an object in Claude Code's user or managed settings. It holds four arrays of prose rules, named `environment`, `allow`, `soft_deny` and `hard_deny`, plus the Boolean `classifyAllShell`. The default is unset, in which case the auto mode classifier uses only its built-in rules. If user settings and managed settings both set the same array, Claude Code concatenates the entries.